Watching the message log of his logistics bot, Tomás notices a slow pattern. A dispatcher asks for the status of three unrelated shipments, and Claude on Amazon Bedrock requests one lookup, waits for the result, then requests the next. Nothing in one lookup depends on another.

The Claude Academy course "Claude with Amazon Bedrock" describes this behavior. Claude can natively put several tool requests in a single message, yet some versions of Claude don't parallelize tool calls as much as a developer would expect. They often make independent calls sequentially, which is less efficient than making them simultaneously.

The remedy is a batch tool, an extra tool that Tomás defines himself and that invokes multiple other tools. It accepts a list of invocations, each with a tool name and its arguments. Offering it greatly increases the chances that Claude asks for all three lookups in one message.